The audit-xls skill, from the earnings-reviewer agent plugin in Anthropic's GitHub repository anthropics/financial-services, includes an instruction for models that use VBA macros. In that case Claude is told to note any macro-driven calculations that can't be audited from formulas alone. The instruction is conditional and applies when the audited model contains such macros.